**Q: Our finance team keeps asking what we get for our Claude Enterprise bill. I assumed the dashboard only shows dollar totals. Is that all it has?**

No, it shows more than cost. The Claude Enterprise analytics dashboard reports usage and cost by group and by user, and it places output next to what that output cost. The examples of output that Anthropic names are artifacts created, files edited, and skills and connectors used. An admin looking at a particular group or user can therefore see what was produced or used alongside the spend. The dashboard can also be filtered by the organization's SCIM groups, and the same data is available through the Analytics API.